A game studio tests its level editor with a desktop agent written in TypeScript on `claude-sonnet-5-6`. A developer adds one wrapper that counts every action the agent takes, and types its parameters as `any` because he can't find the right types in the toolsets helper module.

His driver extends `BetaAbstractComputerToolset20260801`, the beta class for the computer use tool in the Claude TypeScript SDK, and the wrapper is an `execute` override. There, `name` is typed as `BetaComputerMemberName` and `input` as `BetaComputerMemberInput`. Both come from the beta resources module:

```typescript
import type {
  BetaComputerMemberInput,
  BetaComputerMemberName
} from "@anthropic-ai/sdk/resources/beta";
```

Overriding `execute` also counts as implementing `type`, `key`, and `hold_key`. The constructor then raises a configuration error unless he passes `confirm` or turns those tools off with `configs`.